To show a sales team how customers have objected to pricing, a user could ask Claude to find recent moments of pushback in meetings and clip them for sharing. Preparing for a quarterly business review (QBR) with a client could start with a request to create a project holding every meeting held with that client. Both requests are among the example prompts in the Claude marketplace listing for Grain, the meeting capture and transcription tool.